`.claude-plugin/plugin.json` is the manifest of a Claude plugin, the file that holds fields such as the plugin's `name`, `version`, and `description`. It sits inside the plugin folder. The `.claude-plugin/` directory holds the manifest and nothing else, while every other part of the plugin goes at the top level of the plugin folder. In a plugin named `expense-reports`, the paths are:

```text
expense-reports/.claude-plugin/plugin.json
expense-reports/skills/file-expense/SKILL.md
expense-reports/.mcp.json
expense-reports/README.md
```